An Australian surf school owner reads his saved profile and sees short codes where he expected words like "Australia" and "dollars". He asks whether something was entered wrongly.

The codes are intended. In the `## Business context` profile written by the smb-onboard skill of Anthropic's Small Business plugin, Country is an ISO 3166 two-letter code, such as GB, AU, NZ, US or CA. Currency is the ISO 4217 code the business invoices in, such as GBP, AUD or USD. Financial year end is a day and month, such as 30 June. Connected tools are listed by product name, like "Trello", and never by a registration name like "small-business:trello".

His lines could therefore read:

```markdown
- **Connected tools:** Trello
- **Country:** AU
- **Currency:** AUD
- **Financial year end:** 30 June
```